Two questions are worth settling from the terminal ahead of a first call to Claude Platform on AWS. Is outbound web identity federation active, and what is this account's issuer URL? One AWS CLI command covers that:

```bash
aws iam get-outbound-web-identity-federation-info
```

Do the AWS credentials that will sign requests with SigV4 (AWS Signature Version 4) actually work? A different command answers:

```bash
aws sts get-caller-identity
```